**From a twenty-page report to a talk**

A city librarian has to present the annual usage report to the board. His usual method is to paste paragraphs onto blank slides one at a time and then spend an evening fixing the layout.

Claude Slides removes that step. It creates presentations on paid Claude plans, and on Team and Enterprise plans the admin must also have it turned on. He shares what he already has, whether notes, a report or a conversation, and Claude outlines, writes and lays out every slide.

Afterwards he can edit any slide directly on desktop or web and add his own images, such as photos of the renovated reading room. On the day, he can present without leaving Claude. If the board secretary wants a file instead, he exports the deck to PowerPoint or PDF.